Ming Barzani is a blind developer who works in VS Code with a screen reader. He wants to follow a Claude Code conversation, hear when it needs his approval, and jump between exchanges without reading everything in order.

Claude Code 2.1.236 added screen reader support for the transcript in VS Code. Live announcements now cover four kinds of events: replies, permission requests, errors and status changes. That means Ming hears when a reply arrives or when Claude Code is waiting for permission.

The release also added per-turn heading navigation, so he can move through the transcript one turn at a time by heading. Both features are part of the VS Code side of Claude Code from version 2.1.236.